**My browser driver methods get raw JSON dicts from Claude that I have to unpack myself, right?**

No, the SDK hands you typed objects. When you subclass `BetaAbstractBrowserToolset20260801`, the beta browser toolset class in Anthropic's Python and TypeScript SDKs, each member (an action such as `navigate`) receives two things: the call context, and that member's input as a typed object. `BetaBrowserNavigateInput` is one example of such an input type.

The import location depends on your language. Python code takes the input types from `anthropic.types.beta`, and TypeScript code takes them from `@anthropic-ai/sdk/resources/beta`.